**Review comments on a single-pass bug-review prompt for Claude Opus 4.8**

A developer proposed this prompt for an automated reviewer that runs once, with Claude Opus 4.8 choosing which findings to report:

```text
Review this diff. Be conservative and don't nitpick. Only mention important problems.
```

*Comment 1: restrictive phrases.* "Be conservative" and "don't nitpick" are instructions that Claude Opus 4.8 might follow more faithfully than earlier models. It may examine the diff thoroughly, spot the bugs, and leave out the ones it rates below that bar, especially lower-severity ones. Precision typically climbs, but measured recall (the fraction of real bugs reported) can drop.

*Comment 2: do not blame the model too quickly.* If our numbers fall, the prompt is the likely reason. In Anthropic's internal evals Claude Opus 4.8 beats prior models on both recall and precision, and an initial recall dip in a harness tuned for an older model is probably a harness effect.

*Comment 3: "important" is not a threshold.* For self-filtering in a single pass, say concretely what must be reported and what may be skipped:

```text
Review this diff, and report any bugs that could cause incorrect behavior, a test failure, or a misleading result; only omit nits like pure style or naming preferences.
```

*Comment 4: an alternative if we add a ranking stage.* The prompt could then ask for every finding with a confidence level and an estimated severity attached, and say that surfacing something that gets filtered out later beats silently dropping a real bug.

*Comment 5: measure before merging.* Iterate on the wording against a subset of our test cases or evals, and validate gains in recall or F1 score.